**Carbon Arc in the Claude Marketplace: An Overview**

Carbon Arc is listed in the Claude marketplace under the tagline "Data infrastructure for the AI economy." The product offered there is the Carbon Arc MCP Server. Carbon Arc describes it as a data infrastructure layer that takes questions written in natural language and converts them into real-world signals for decision-making. According to that description, the server does this by providing access to proprietary data.

The listing names four core functions. The first is asking questions in ordinary language and getting structured data tables back. The listing's own example of such a question is "Show me Walmart's 2025 credit card spend," which names a company, a year and a metric in a single sentence.

A second function is search by name. Users can look up companies, locations and metrics, and this search is based on the data that is available.

The remaining two functions are analytical. One is analyzing trends across different time periods and geographic regions. The other is exploring relationships between entities and available data.

Taken in order, the four functions of the Carbon Arc MCP Server are asking for a table, searching by name, analyzing trends over time and geography, and exploring how entities relate to the data on offer.